Removing 100 tokens from a reply saves as much as removing 500 tokens billed at the regular input price from a prompt. That arithmetic holds on Claude Fable 5.1, Claude Fable 5.2, Claude Opus 5.5, Claude Sonnet 5.5, and Claude Haiku 5.5, where the ratio of output token price to input token price is five to one. A developer looking for savings on the Claude API can therefore tell the model to answer more briefly.